Two identifiers can be read from one Claude API call in C#, and each has its own home. The parsed `Message`, which `Deserialize()` produces, identifies itself through `ID`. The request id is found one level out, on the HTTP response that the Anthropic C# SDK hands back when the call is made with `WithRawResponse`. That property is named `RequestID`.

```csharp
using var response = await client.WithRawResponse.Messages.Create(new MessageCreateParams
{
    Model = "claude-opus-5-6",
    MaxTokens = 1024,
    Messages = [new UserMessageParam { Content = "Good morning" }],
});

var requestId = response.RequestID;
Message message = await response.Deserialize();
Console.WriteLine($"request {requestId}, message {message.ID}");
```